**URL security requirements in SEP-1036**

SEP-1036, the Model Context Protocol (MCP) proposal created 2025-07-22 and now Final, defines URL mode elicitation, in which a server gives the client a URL for the user to visit. It places three requirements on those URLs. Clients must validate them to prevent Server-Side Request Forgery (SSRF) attacks. Only HTTPS URLs are allowed. Clients must clearly display the target domain to users. The proposal is preserved as a historical record, so the current specification is the authority on present rules.